When Claude handles a request without the skill you expected, first make sure the skill's toggle is on in your skills list. Next, try naming it outright, as in "Use my brand guidelines skill to create a presentation." Two parts of the skill itself also deserve a look. Its instructions should be clear and well-structured, and a plain explanation of when the skill applies belongs in its description field.